A film club's newsletter tool asks Claude for background on this month's director. Having wired up custom functions before, the developer builds a handler that waits for a search request, expecting to fetch pages and post them back. The handler never fires, yet the answer draws on search results.

This is how server tools work in the Claude API. Web search is one of them: Claude runs the tool internally and works the results directly into its response, with no further user interaction needed. The run-and-reply cycle that the developer remembered applies to client tools, where the application executes a `tool_use` block and returns a `tool_result` block. The search handler can be deleted.

One case needs care. If a response contains a client `tool_use` block together with a `server_tool_use` block that has no result yet, the server call is unfinished, and its result arrives in a later response.